**I'm new to Claude Cowork and everything I work on lives in Documents, with some strays on my Desktop and in Downloads. Can't I just give Claude the whole Documents folder and save myself the sorting?**

Avoid that. Pointing Claude Cowork at a catch-all folder such as Documents, Downloads or Desktop is like letting a new colleague rummage through every file you have. The folder you choose sets what Claude can read, write and, with your confirmation, delete.

Use a dedicated working folder instead:

1. Create a folder for the piece of work.
2. Move or copy in only the files that the work needs.
3. Point Claude at that folder.

For a quarterly report, for example, the folder would hold the draft and its source files and nothing else.